**Q: I sent a Claude API Message Batch with the wrong prompts. If I cancel, does everything halt on the spot?**

Not necessarily. A Message Batch, which is a batch of Message creation requests, may be canceled any time before processing ends:

```
POST /v1/messages/batches/{message_batch_id}/cancel
```

Once cancellation is initiated, the batch enters a `canceling` state. In that state the system may complete any in-progress, non-interruptible requests before it finalizes the cancellation, so some of your requests can still finish after you make the call. Keep the timing condition in mind too: the window for canceling lasts only until processing ends.